A team upgrades its integration, leaves its sampling settings in place, and finds every call rejected with HTTP 400 on each model it tries. That pattern fits Claude API version `2026-10-21`, which treats the mere presence of `temperature`, `top_p` or `top_k` as a validation error for all models. Removing two of the three is insufficient, since any single one causes the rejection. A 400 is not retryable, so the calls keep failing until the code stops sending all three fields.